Small business owners have too much tool sprawl for a skill to depend on a connected tool, so every skill in Anthropic's Small Business plugin must run with no connectors at all. When one is missing, the usual alternatives are a CSV or XLSX upload, pasted text, a forwarded email, web research, or files the owner sends by hand. The skill names the alternative directly and without apology. The plugin's authoring reference, `skill_authoring.md`, calls this fallback mandatory: "a hard design requirement, not a nice-to-have."